A video game studio uses Claude to write quest dialogue and is consolidating its infrastructure on Google Cloud. One leftover is the Amazon S3 bucket that its Claude workspace writes to, and the studio's platform engineer wants a Google Cloud Storage bucket to replace it.

That S3 bucket is customer-owned storage for Enterprise Frontier Safeguards (EFS), a beta feature that sends Sealed Safety Data to a bucket the customer owns. The usual steps for changing buckets cover a move to another S3 bucket. For a move from Amazon S3 to Google Cloud Storage, the engineer talks to the studio's Anthropic account team, because Anthropic limits the number of buckets.

A broader rule applies to organizations on Claude Platform on AWS. There, the customer asks the Anthropic account team before changing the bucket at all, including a move from one S3 bucket to another.